**Q: I thought `subagent_type` was mandatory in the Agent tool's input. Also, how do I see which subagents exist? TypeScript Claude Agent SDK.**

It is no longer mandatory. Version 0.2.70 of the Claude Agent SDK for TypeScript changed `AgentToolInput.subagent_type` to optional, and when it is omitted it defaults to the `general-purpose` agent. Code that handles `AgentToolInput` values should therefore allow for the field being absent.

To see the available subagents, call `supportedAgents()`. Version 0.2.63 added this method to the Query interface for viewing them. A project on version 0.2.70 or later has both the method and the optional field.